**Reference card: the `thinking-binding-controls-2026-08-01` beta**

*Context.* Claude models with preserved thinking run a prefix check, on the Claude API and some cloud platforms, whenever a request sends thinking blocks back. A block fails if `system`, `tools` or an earlier message changed after Claude produced it, or if a thinking block between others was left out or moved.

*What the beta header unlocks.*

- Request side: `thinking.block_binding.prefix_mismatch_behavior`
- Response side: the `input_transformations` array

*Outcome when a block fails.*

| Setting | HTTP result | Notes |
| --- | --- | --- |
| `"error"` | 400 error | The message names the first invalid block. |
| `"drop_block"` | Success | Invalid blocks are removed and not billed, though dropping them can cost more. |
| Omitted or `null` | Decided by the receiving model | See the lists below. |

*Defaults when the setting is omitted or `null`.*

- 400 error: Claude Fable 5.2, Claude Mythos 5.2, Claude Mythos 5.1, Claude Opus 5.6, Claude Sonnet 5.6.
- Either a 400 error or no error: Claude Fable 5.1, Claude Opus 5.5, Claude Sonnet 5.5, Claude Haiku 5.5. With no error, the failing blocks reach the model and are billed.
- Message Batches API: batch items with the setting unset get no error, and the API can drop the failing blocks.

*Invalid combination.* If thinking is off, meaning `"disabled"` or `"between_tools"`, including `prefix_mismatch_behavior` produces a 400 error on every model. Leave the setting out of those requests.